**Beginner question: the last step for a Claude Enterprise MCP tunnel on Docker Compose is cleanup. My test call logged a 200, so am I supposed to remove the tunnel now?**

Leave it in place if you plan to use it. Cleanup here means removing the tunnel, and you do that only when you have no further need for it. It isn't a routine step that follows verification. A `200` or `202` status on the `request completed` line in the `mcp-proxy` log, written by the stack's proxy at the time of your test tool call, tells you that the tunnel works, so keep it running for your connectors.